The weekly research report in Claude Academy's AI Fluency for Scientists (beta) begins as work done once in a chat with Claude. Ask for the most interesting things from the past week related to your line of work, including news, new papers and preprints, with a link and a date for each. Give feedback such as "I already knew about these" or "this one is outside my area." Then ask what else you might not think to look up, and request one idea for something you might do differently in your work.